By day, Yuki's inventory agent asks warehouse staff for approval through a `canUseTool` callback. Overnight nobody is there to answer, so she keeps a second copy of the configuration with the callback stripped out.

One option in the TypeScript Agent SDK removes the need for that copy. With `permissionPrompts: 'none'`, Claude Code denies the tool calls that would have prompted, even when `canUseTool` or an MCP prompt tool is also set. The option requires Claude Code v2.1.259 or later.

```typescript
import { query } from "@anthropic-ai/claude-agent-sdk";

for await (const message of query({
  prompt: "Reconcile today's stock counts",
  options: { permissionPrompts: "none" },
})) {
  if (message.type === "system" && message.subtype === "permission_denied") {
    console.log(message.tool_name, message.message);
  }
}
```

`SDKPermissionDeniedMessage`, handled above, reports those denials along with the ones Claude Code decides on its own. Being best-effort, it can miss one; the result message's `permission_denials` is authoritative.